**Q: I'm new to this. What should I actually write in the prompt when asking Claude to merge duplicate entities?**

List the entities, then give four rules. The Claude Cookbook knowledge graph guide formats each entity as a "- name: description" line inside `<entities>` tags and sends this Python template to `claude-sonnet-5-5`, once per entity type:

```python
RESOLVE_PROMPT = """Below are {entity_type} entities extracted from several documents. Some are different surface forms of the same real-world entity.
<entities>
{entity_list}
</entities>
Cluster them. Each input name must appear in exactly one cluster's aliases list. Entities that are genuinely distinct get their own single-element cluster. Use the descriptions to avoid merging entities that merely share a name. The canonical name should be the most complete, unambiguous form."""
```

A cluster is one real-world entity: a canonical name plus its aliases. The rules put every name in exactly one cluster, keep distinct entities alone, use descriptions to separate namesakes, and pick the fullest unambiguous name as canonical.